**`<ac:structured-macro>` and `<ac:task-list>` in Confluence storage format**

`<ac:structured-macro ac:name="...">` writes a macro in storage format, Confluence's XHTML body format. Per the confluence plugin's API reference in Anthropic's claude-tag-plugins repository, `info` and `expand` keep content in `<ac:rich-text-body>`, `code` uses a CDATA `<ac:plain-text-body>`, and `toc` is self-closing. Task lists have their own element, `<ac:task-list>`.

```xml
<ac:structured-macro ac:name="info"><ac:rich-text-body><p>Heads up.</p></ac:rich-text-body></ac:structured-macro>

<ac:structured-macro ac:name="code">
  <ac:parameter ac:name="language">python</ac:parameter>
  <ac:plain-text-body><![CDATA[print("hi")]]></ac:plain-text-body>
</ac:structured-macro>

<ac:structured-macro ac:name="toc"/>

<ac:structured-macro ac:name="expand">
  <ac:parameter ac:name="title">Details</ac:parameter>
  <ac:rich-text-body><p>Hidden content.</p></ac:rich-text-body>
</ac:structured-macro>

<ac:task-list><ac:task><ac:task-status>incomplete</ac:task-status><ac:task-body>Do the thing</ac:task-body></ac:task></ac:task-list>
```